An educator who teaches at the K-12 level and wants to use Claude might first come across Claude for Education, but that product is focused on universities. Anthropic points K-12 educators to a different product made for them, with a starting page at claude.com/solutions/teachers. The right choice for a K-12 educator is Claude for Teachers.